Site supervisors at Ingrid's firm type things like "who's leading the 0142 job?" Her lookup needs the whole job number, and it returns the entire record when only a name was wanted. She considers patching both problems with extra cleanup code.

In tool use with the Claude Messages API, the tool's `description`, which is plain text Claude reads, can tell Claude how to prepare its inputs. A Claude Academy example for Meridian, a fictional consultancy, does this for a tool with `project_id` and `fields` parameters:

```text
Use this only when the user asks
about a specific project by name or job number; if only a partial
number is given (e.g. 'the 0142 job'), normalize it to the full
MEG-YYYY-NNNN format before calling. Pass the fields parameter to
fetch just the fields the question needs instead of the whole
record.
```

Ingrid writes equivalent instructions with her firm's number format.